**How do I switch on MCP file transfers in Claude Desktop on 3P?**

Two separate settings control it, one for each direction. In Claude Desktop on third-party (3P), sending files to managed Model Context Protocol (MCP) servers is off by default, and saving files from them is off by default too. `mcpFileUploadsEnabled` turns on sending, and `mcpFileDownloadsEnabled` turns on saving.

An admin who wants both directions turns on both settings. Before changing either one, note that each setting applies to every http server in `managedMcpServers` at once, so Anthropic says that turning on either is only for setups where admins trust each of those servers.